# Worked example: chasing a wrong result in the MCP Inspector's Tools tab

A developer has written an MCP server whose weather tool takes `city` and `units`, and the tool returns the wrong temperature. She opens the MCP Inspector web client, the graphical interface for exercising an MCP server:

```bash
npx @modelcontextprotocol/inspector node build/index.js
```

**First call.** In the Tools tab she selects the tool and sees its description, its annotations and its input schema drawn as a form. She fills in both fields and presses **Execute Tool**. The result appears below, where structured content, embedded resources and images are all handled natively. If her server uses the modern protocol era rather than the legacy one, the screen also shows mirrored `Mcp-Param-*` headers, excluded tools and distinct `-32602` error panels.

**Second call.** She changes `units` and executes again. Both calls now sit in the **History** panel under the form and result, each with its outcome, time and duration. The panel keeps up to 20 runs per tool, and expanding one reveals the arguments sent and the full result envelope.

**The diff.** She ticks both runs and chooses **Compare**. The diff of arguments and results shows that `units` changed while the temperature did not, so the tool is ignoring that argument. To repeat the first call, she presses **Re-run**, which loads its arguments back into the form and sends them again. She does this before disconnecting, because the history belongs to the session and is cleared by a disconnect or a switch of servers.

**Under pressure.** After fixing the bug she presses **Load test**, beside **Execute Tool**. Its panel calls the tool, or a pasted scenario, repeatedly and concurrently over this tab's connection, then summarizes latency and error rate.